One Claude Tag setting is always null on a Slack workspace, because channels alone can store it and it is never handed down from another settings level. It controls the way Claude participates in a channel and has four options: `thread`, `mention_only`, `automatic` and `always_awake`. Anthropic's public beta Terraform provider shows it on the `anthropic_beta_claude_tag_slack_channel` data source under the name `settings.reply_mode`.

```hcl
output "mention_only" {
  value = data.anthropic_beta_claude_tag_slack_channel.example.settings.reply_mode.mention_only
}
```